**Q: OK, I built my custom roles in Claude Enterprise and they look great, but how do I actually attach them to our teams?**

Roles reach people through groups. Navigate to Organization settings > Groups and click "Add group" to create one group for each team or tier in your plan. Then assign each group to the custom roles it should have, and add members to the right groups. An Engineering group, for example, would be assigned the role you built for engineers. One more condition applies: the capabilities take effect only for members whose role is set to "Custom." Before migrating anyone, confirm they belong to a group with a custom role assigned, or they will lose access to all governed features.